Marek sells hand-built bicycle frames and invoices his customers in złoty. Reading how his business report decides what to flag, he sees a line about failed payments over "200" and asks whether he must convert that figure from dollars first.

He does not. In the business-pulse skill of Anthropic's Small Business plugin, amount thresholds are in the business's own currency, and the thresholds file points to `shared/currency-and-locale.md` for that rule. As the file puts it, "200" means 200 of whatever the business invoices in. For Marek, a failed transaction above 200 złoty crosses the yellow line.

The reason is the purpose of these numbers. The file describes them as "attention lines, not legal ones," marks for when something deserves the owner's look, so they do not need converting between currencies.